A quote resting on a made-up burden rate contains an error that stays hidden until the job runs. To prevent it, a rate that is absent everywhere (no `MFG_*` variable, no confirmed value and no placeholder in the plant profile) is never replaced with a believable guess. The estimator instead gets a partial buildup that stops where the rate is required, along with the name of the missing rate and the lines it holds up. Claude receives this instruction from the quote-build skill in the Claude for Manufacturing plugin.